**Memo to a team adopting Go for Claude API work**

Before the first ticket is opened, here is what to expect from Anthropic's Go SDK and the conventions we will follow.

**Scope.** We get the Claude API, plus tool use through `BetaToolRunner`, which is a beta feature. We do not get the Agent SDK, because it is not yet available for Go. Any plan that assumes it needs revising.

**Dependency.** One command adds the SDK to a module:

```bash
go get github.com/anthropics/anthropic-sdk-go/v2
```

**Keys.** Passing a key explicitly looks like `anthropic.NewClient(option.WithAPIKey("your-api-key"))`. Treat that as the exception, reserved for code that must inject a specific key. In review, ask why it is there, and reject any real key written as a literal.

**Models.** Unless a ticket says otherwise, use Claude Opus 5.6, id `"claude-opus-5-6"`. A ticket asking for Fable or for maximum capability gets `"claude-fable-5-2"`. One asking for a less expensive tier gets a current-generation option, either `"claude-sonnet-5-6"` or `"claude-haiku-5-5"`.

**Reading replies.** A response from `client.Messages.New` carries its output as blocks in `response.Content`. Walk the whole list and identify each block's type before reading it:

```go
var answer strings.Builder
for _, block := range response.Content {
    switch variant := block.AsAny().(type) {
    case anthropic.TextBlock:
        answer.WriteString(variant.Text)
    }
}
fmt.Println(answer.String())
```

`block.AsAny()` returns the concrete block, and the `anthropic.TextBlock` case is where `variant.Text` becomes available. This version gathers the text from all text blocks into one string.